**We've added quote extraction, citations and repeated runs to our Claude pipeline. Can we drop the validation step now?**

Keep it for anything critical. Techniques for reducing hallucinations, meaning output that is factually incorrect or inconsistent with the given context, lower their frequency significantly but don't eliminate them entirely. That limit applies to the methods you listed and to the others: allowing Claude to say "I don't know," reviewing summarized reasoning in `thinking` blocks, iterative refinement through follow-up prompts, and restricting Claude to the provided documents. Always validate critical information, especially when a high-stakes decision depends on it. The citations you already collect help with this work, because a response that cites quotes and sources for each claim is auditable.